**`egress.swap_header_names`**

`egress.swap_header_names` lists the request headers into which the self-hosted Claude Managed Agents egress gateway may put a credential's real value. The gateway is the proxy that replaces a sandbox's placeholder with the secret. By default, `Authorization` is the only such header. When you allow others, include `Authorization` in the list alongside them. For the Docker Compose stack, the equivalent is `CMA_EGRESS__SWAP_HEADER_NAMES` in `.env`. Headers are the only target: the gateway never puts a value into a URL or a body.